**Which workshop uses an edgartools Skill and a weekly memo deployment**

A weekly memo deployment, a shared memory store and outcome-graded scorecards appear together in one of Anthropic's Code with Claude workshops, along with sub-agent specialists and an edgartools Skill. All five are parts of a desk for researching SEC filings on Claude Managed Agents. That workshop is "The Research Desk", found under `research-desk/` in the GitHub repository `anthropics/cwc-workshops`.